A telecom operator's network assistant is about to absorb tools from three regional systems, for a total of 12,000. The developer wants Claude to look through them on demand and asks what ceilings apply before writing the request builder.

The tool search tool in the Messages API has two input limits. First, one request may hold at most 10,000 tools marked `defer_loading: true`, the flag that keeps a definition out of context until a search finds it. All 12,000 cannot be deferred in a single request, so the builder has to send a subset, such as one region's tools.

Second, the search input has a maximum length: 200 characters for a regex pattern and 500 characters for a BM25 query. A regex pattern over 200 characters does not fail the HTTP request. The API returns a 200 response whose search result carries the `error_code` value `invalid_tool_input`.